**Storing a login for Claude, and which logins are excluded**

Many banks and single sign-on providers are among the logins that Claude's cloud browser can't save, so not every site can be set up for sign-in on later visits. Where saving is possible, the step happens in the middle of a browser task, at the moment the user signs in to the site. The option to select at that point is labeled "Save for next time." Anthropic announced it on Dec 18, 2026 as the way to start using saved logins for Claude's browser tasks, a beta feature.